**What tools does the Coteach plugin list?**

The Coteach listing in the Claude marketplace names one tool, `CreateDiagrams`, under its Tools heading. No other tool appears there. Coteach itself is a plugin that helps K-12 math educators create classroom-ready diagrams directly in Claude. According to the listing, an educator describes the needed visual in plain language, and Coteach generates up to four separate math diagrams. The listing gives the name `CreateDiagrams` alone, without describing its parameters or its output format.